In the ticket for the organization's Owner, a developer at an architecture-software vendor pasted `http://docs-mcp.example.corp:8080` as the address of the documentation MCP server. That is the internal address from the tunnel's route list, and it isn't what the Owner needs.

For a server reached through an MCP tunnel in Claude Enterprise, the connector URL is the MCP server's tunnel hostname plus its path. With a route named `docs` and the path `/mcp`, it looks like `https://docs.abc123.tunnel.anthropic.com/mcp`.

Because the vendor uses **Tunnel OAuth configuration**, the connector setting that holds the OAuth URLs, the ticket also needs:

- the collected values: issuer, authorization, token, and any registration endpoint, and requested scopes
- the authentication settings to choose
- the OAuth client ID, if there is one

The developer rechecks the values first, since they're fixed after the Owner adds the connector.